**How far Sign Out User reaches**

The Claude API's Sign Out User endpoint (`POST /v1/organizations/users/{user_id}/sign_out`, in beta for Claude Enterprise organizations) ends a member's sign-in sessions and removes their trusted devices. Its reach is wider than the organization that makes the call. Sessions and trusted devices are cleared wherever the member uses Claude, which includes any other organizations they belong to and their individual plans. The member stays in the calling organization afterward.